**Q: I already have an OAuth client ID and secret for a remote MCP server. Can I register them when I add the server to Claude Code from JSON?**

You can. With `claude mcp add-json`, put an `oauth` object inside the HTTP server's JSON and add the `--client-secret` flag to the command:

```bash
claude mcp add-json my-server '{"type":"http","url":"https://mcp.example.com/mcp","oauth":{"clientId":"your-client-id","callbackPort":8080}}' --client-secret
```

The `oauth` object in this example holds `clientId` and `callbackPort`, while `--client-secret` sits outside the JSON as a command-line flag. Replace `your-client-id` and the URL with your own values. As with any `add-json` call, the JSON must match the MCP server configuration schema and be properly escaped in your shell. Run `claude mcp get my-server` to verify that the server was added.